`GetH323Helper()`, `GetMeetingPhoneHelper()`, `GetMeetingRemoteController()` and `GetUIController()` are four `IMeetingService` getters for Windows-only features of the Zoom Meeting SDK. The Zoom plugin's hierarchy guide in Anthropic's knowledge-work-plugins repository maps the first to H.323/SIP, used for room system integration, and the second to phone dial-in and dial-out. The third provides remote control, and the fourth provides UI control.